On a surveying firm's field laptop, a C# utility fetches a report from the Claude API, yet nothing ever appears in the folder where crews look for it. The code calls `client.Files.Download` and stops there.

That method in the Anthropic C# SDK returns an `HttpResponse`, the SDK's type for binary content, and saving it takes three further steps. `await response.ReadAsStream()` produces a stream of the content. `File.Open(path, FileMode.Create)`, from `System.IO`, opens the destination on disk. `CopyToAsync` moves the content from the first stream into the second.

```csharp
using System.IO;
using Anthropic;
using Anthropic.Models.Files;

AnthropicClient client = new();

FileDownloadParams parameters = new() { FileID = "file_011CNha8iCJcU1wXNR6q4V8w" };
var path = "/home/user/documents/report.pdf";

using var response = await client.Files.Download(parameters);
using var contentStream = await response.ReadAsStream();
using var fileStream = File.Open(path, FileMode.Create);
await contentStream.CopyToAsync(fileStream);
```

A file is only one possible target. `CopyToAsync` accepts any .NET `Stream`, so the firm can swap the destination later without changing the download.